**Questions and answers: merchant agents in the Claude commerce blueprint**

**What is a merchant agent?**
In Anthropic's open blueprint for commerce agents on Claude, a merchant agent is an internal agent that runs store operations so that merchants can question performance. The blueprint's other agent, the consumer agent, faces customers.

**Which skills does it have?**
Five are listed: sales analytics and insights, catalog and inventory management, promotions, campaign management, and personalization and memory.

**Does a company have to be a retailer to use it?**
No. The repository ships with four reference implementations, covering retail, travel, telecom, and entertainment. Anthropic calls these starting points and says that the agent pattern isn't limited to any of them.

**What can it be built on?**
The repository provides reference implementations for building each agent, the merchant agent included, with Claude's frameworks: the Messages API, the Claude Agent SDK, and Claude Managed Agents.

**How do those three differ?**
With the Messages API, a team gets direct model access and full control over its agent loop. The Claude Agent SDK is meant for teams that want to build the harness themselves, and it supplies the agent loop and tools that power Claude Code. Claude Managed Agents is a composable suite of APIs for building production agents without managing infrastructure.

**Which languages does the Claude Agent SDK come in?**
It is offered in Python or TypeScript.